**The memory tool as cross-session recovery for coding agents**

Claude's memory tool, a client-side Claude API tool that keeps files under `/memories` in storage your application controls, can act as a recovery mechanism for software projects that span multiple agent sessions. The condition is deliberate design: you decide up front which memory files exist and what they hold, instead of letting notes accumulate ad hoc as work progresses. With that structure in place, each new session resumes from whatever state the last session recorded.